**Q: If I turn on computer use in Claude Cowork and ask for something in Slack, will Claude just start moving my mouse around?**

Taking over the mouse is the fallback. With computer use enabled in Claude Cowork or Claude Code, Anthropic says Claude reaches for the most precise tool first, starting with connectors, which link it to services like Slack or Google Calendar. A Slack task would begin with the Slack connector if one is there. When no connector exists, Claude can directly control your browser, mouse, keyboard and screen, scrolling, clicking to open things and exploring as needed. Anthropic states that it always asks for your explicit permission first.